**Blank screen before Opus 5.6's summary: is there a feature for that gap?**

*Q: New to the Claude API. My chat page streams summarized thinking from Claude Opus 5.6, and people see nothing for a while at the start. Does the platform offer anything for this, and what is it called?*

Look for thinking titles. That is the feature to use when you want to display status during the pause before a late summary.

The pause exists because Claude Opus 5.6 and Claude Sonnet 5.6 send the thinking summary only after the reasoning has ended. Code that requests `"display": "summarized"` and prints `thinking_delta` events therefore shows the summary after a wait. Thinking titles cover that wait with status, and the summary and answer stream in afterward.